**Q: Do I have to set up my Claude app skills a second time for Claude Code in the terminal?**

No. Skills enabled in your Claude settings also load in Claude Code in your terminal when you sign in with the same Claude account. That covers skills you created or turned on, plus skills an owner provisioned for your organization. To see them, run:

```
/skills
```

They are listed under "claude.ai sync."

Two conditions apply. You need Claude Code v2.1.273 or later. Skills also don't sync when Claude Code is signed in with an API key or runs on a cloud provider such as Amazon Bedrock, so check your version and sign-in method if they're absent.